Four choices are put to a lawyer whose timeline has thin coverage for some period. The lawyer can stop there and have the gap noted, or supply more material (Bates, folder, mailbox). If another MCP connector is configured, it can be tried. A web search for public-record events in the window is also on offer, with the warning that results will carry the tag `[web search — verify]` and should be checked against a primary source before anyone relies on them. This menu comes from `/chronology`, a skill in Anthropic's litigation-legal plugin in anthropics/claude-for-legal.